The whole catalog of a coffee roaster is pasted into each prompt, because its developer has found no other way to let Claude see product details. The catalog keeps growing, and most questions touch only one or two entries.

Defining a tool lets Claude ask for just the record it needs. In the Python SDK for the Claude API, a tool is a `ToolParam` dict with three keys: `name`, `description` and `input_schema`. The schema describes the arguments, here one required string called `id`.

```python
get_record: ToolParam = {
    "name": "get_record",
    "description": "Get a product or supplier record by ID.",
    "input_schema": {
        "type": "object",
        "properties": {"id": {"type": "string"}},
        "required": ["id"],
    },
}

response = client.messages.create(
    model="claude-opus-5-6",
    max_tokens=16000,
    tools=[get_record],
    messages=messages,
)
```

The definition goes into the `tools` list. When the response contains a `tool_use` block, the roaster's code reads `block.input["id"]`, performs the lookup itself and returns the result.